**Sending a Zoom Mail thread to TRASH and back**

To put an email thread in the TRASH folder with the Zoom Mail API, send `POST` to the thread's path with `/trash` appended. To take it out again, use `/untrash` instead.

```
POST https://api.zoom.us/v2/emails/mailboxes/{email}/threads/{threadId}/trash
POST https://api.zoom.us/v2/emails/mailboxes/{email}/threads/{threadId}/untrash
```

According to the Mail endpoint inventory in the Zoom plugin's rest-api skill (anthropics/knowledge-work-plugins), the call that moves a thread into TRASH has the operation ID `trash_email_thread`, and the one that moves it out is `untrash_email_thread`.